**What does `organization_media_urls_disabled` mean in the Claude API?**

*My Messages API calls that link to hosted images started failing with this code today, and the matching requests in my message batch came back `errored`. I changed nothing.*

An organization admin has turned off **Allow images and PDFs by URL** on the **Capabilities** page of the Claude Console. While it is off, any Messages API request containing an image or PDF with a `url` source fails with that error code, and each such request in a message batch gets an `errored` result. Other source types keep working. Embed the file as base64 data in the request, or upload it with the Files API and reference the `file_id` that it returns.